A tester on Diego's team reports something odd. Their Python connector turns away a video that is over the account's quota, yet the call comes out looking as if it had worked. The handler returned only `{"resultType": "complete", "isError": True}`.

The cause lies in how `mcp` 2.3.0 treats results when a server handles file uploads from Claude, through the experimental MCP extension `io.modelcontextprotocol/files`. Each `complete` result must hold a valid `content` list. When the list is missing, the SDK can drop `isError`, and a refusal then looks like a success. Diego fixes it by adding `content`, with a sentence that the user can act on:

```python
return {
    "resultType": "complete",
    "isError": True,
    "content": [{"type": "text", "text": "Your storage is full. Free some space and try again."}],
}
```

The rule applies to every `complete` result, refusals and successes alike.